**Q: Am I reading this right? In the TRES Finance GraphQL API, the platform name is lowercase when I filter a query but uppercase when I create a rollup rule?**

Yes, the casing depends on where the name appears. The tres-rollup-rules skill in the TRES Finance plugin for Claude Code spells out three cases. Query filters take lowercase names, as in `asset(platform: "ethereum")`. Mutation inputs take the uppercase enum, so a rollup rule (which aggregates repetitive sub-transactions into one entry per interval) is created with `rule.platform: ETHEREUM`. Values that queries return are uppercase as well, matching the mutation form rather than the filter form.